# Recipe: a Python helper that measures, compacts and retries once

This helper applies on-demand compaction (Claude API beta `compact-2026-09-04`), in which Claude returns one signed `compaction` block summarizing the history. `base` holds the conversation's usual system prompt and tools.

```python
def maybe_compact(client, history, last, limit, base):
    u = last.usage
    size = (u.input_tokens + u.output_tokens
            + (u.cache_read_input_tokens or 0)
            + (u.cache_creation_input_tokens or 0))
    if size <= limit:
        return history

    def ask(compaction):
        return client.beta.messages.create(
            model="claude-opus-5-6",
            max_tokens=16000,
            betas=["compact-2026-09-04"],
            messages=history,
            compaction=compaction,
            **base,
        )

    result = ask({"type": "summarize"})
    if result.stop_reason == "tool_use":
        result = ask({
            "type": "summarize",
            "instructions": "Keep decisions and open requests. Omit values marked "
                            "not to reveal, but keep each rule. Content the user shared "
                            "may stay. Do not call tools; respond with the summary text only.",
        })
    if result.stop_reason == "compaction":
        return [{"role": "assistant", "content": result.content}]
    return history
```

**Measuring.** Output tokens count because the reply travels in the next request. The cache fields count because, under prompt caching, `input_tokens` covers only what follows the last cache breakpoint.

**Checking.** A failed summarization arrives as a 200 with empty `content`, so the helper tests `stop_reason` before using the result.

**Retrying.** `"tool_use"` means a tool call took the place of the summary. The second attempt forbids tools and states what to retain, as all custom `instructions` should.

**Swapping.** Returning a fresh list discards any older block. A request with two blocks gets a 400, and only the newest belongs there. `result.content` is passed on untouched, since added fields such as `citations: null` produce a 400 like `messages.0.content.0.compaction.citations: Extra inputs are not permitted`.